**Exact matching, loose matching, and no partial completion**

Some extracted fields call for an exact match, while a sentence may be correct despite slightly different wording. Claude Academy's fictional consultancy Meridian handles both when grading Claude models on its project reports. It demands an exact match for project ID and for schedule status, and it tolerates small wording differences in the top risk because that field is a sentence. Two correct fields out of three do not complete the task, since a report counts only with every field right. A script of Meridian's applies these checks against the expected answers.